**So Claude hit the output limit while asking for a bash command. I'm not going to run it, obviously, but can I just ignore the call and move on?**

Skipping execution is right, but Anthropic's Python orchestration mode example for the Claude API doesn't ignore the call. When `stop_reason` is `max_tokens` and the response holds `tool_use` blocks, none of those tools run, yet each call still receives a `tool_result`. The check is the first case in the dispatch, so it applies ahead of every tool name:

```python
match block.name:
    case _ if response.stop_reason == "max_tokens":
        output, is_error = "cut off at max_tokens, so not run", True
```

That `output` becomes the result's `content`, `is_error` is true, and `tool_use_id` is the block's `id`. The results are appended as a user message, and the main loop continues with another request.